**Wanting to train Claude on a lab's own data**

A research software engineer, Yusuf Demir, has thousands of annotated protein records. His plan is to train a Claude model further on them, a process called finetuning, and to pay for it with free research credits from Anthropic.

Anthropic's AI for Science Program does not cover that plan. Anthropic does not currently provide finetuning access via an API. Finetuning access to Claude models is in preview mode via AWS Bedrock, and it is not covered by the AI for Science Program.

What the program offers researchers in academia and nonprofit organizations is free API credits for the standard Claude model suite. Yusuf can apply for a project that calls standard models through the API. If finetuning is essential, the AWS Bedrock preview is where that access exists, outside the program and its credits.